# What tool search costs on the Claude Messages API, and where caching fits

Every tool definition that enters Claude's context is input, and a large tool library makes that input large before any work begins. The tool search tool addresses this by letting you mark definitions with `defer_loading: true`. Claude then searches the catalog and loads only what a request calls for.

## Metering

Running a search adds no separate server-tool meter. Other server tools may be tallied in the response's `usage.server_tool_use` object, but that object contains no field for tool search. The cost appears in input tokens instead: once a search loads a definition into context, it is counted the same way as any ordinary tool definition.

This explains one of the thresholds for adopting the tool. When definitions take up more than 10k tokens, tool search is recommended. The other triggers, any one of which is enough, are a catalog of 10 or more tools, selection accuracy that falls as tools are added, an aggregation of multiple MCP servers (200+ tools), and a library that keeps growing.

## Caching

Prompt caching uses `cache_control` to mark a cache breakpoint. That marker and `defer_loading: true` cannot sit on the same tool, and a request that combines them is rejected with a 400 error. The breakpoint belongs on a tool that is not deferred.

Such a tool should normally be at hand. The recommended setup leaves the 3–5 tools you use most frequently non-deferred, and any of them can carry `cache_control`.